**Waiting on a step that runs only once**

Ten minutes after launching her local setup, a developer building a knitting-pattern converter still has no server to talk to. She has been waiting on the assumption that it is merely slow. She is using the Docker Compose stack for self-hosted Claude Managed Agents, which is meant for development on a single machine.

The server has a prerequisite. A one-time container named `migrate` creates the database tables, and the server starts only after that container exits with status `0`. A `migrate` run that ends with any other status, or hasn't ended, keeps the server from coming up. Its output is the place to look:

```bash
docker compose logs migrate
```

She runs this in the terminal she keeps for `docker compose` commands and reads what the table-creation step reported.